Giving a Claude Managed Agents session access to what was saved in earlier sessions means connecting it to a memory store, a public beta feature holding persistent text files. The connection is declared as a session resource of type `memory_store`. It goes into the list that also carries `file` and `github_repository` entries, namely the `resources` argument of `client.beta.sessions.create` in the Python SDK.

```python
memory = {
    "type": "memory_store",
    "memory_store_id": store.id,
    "access": "read_write",
    "instructions": "User preferences and project context. Check before starting any task.",
}
session = client.beta.sessions.create(
    agent=agent.id,
    environment_id=environment.id,
    resources=[memory],
)
```